**Q: We're porting our Claude Mythos 5 config from Microsoft Foundry to Amazon Bedrock. Can I copy the model name over unchanged?**

No, Amazon Bedrock uses a prefixed ID. The two values are:

```
Microsoft Foundry:  claude-mythos-5
Amazon Bedrock:     anthropic.claude-mythos-5
```

Bedrock is the only one of the model's five platforms with the `anthropic.` prefix. The plain `claude-mythos-5` is the ID on the Claude API, Microsoft Foundry, Claude Models on Google Cloud (Google managed) and Claude Models on Google Cloud (Anthropic managed). A move among those four keeps the same string, while a move to or from Bedrock changes it. Claude Mythos 5 is available only to organizations verified through Anthropic's verification programs.